**My sixth graders read well below grade level. Will the lesson planner just give me easier content?**

No, the content stays at grade level and the sentences get easier. The `k12-lesson-plan-creation` skill, in Anthropic's GitHub repository anthropics/k12-teacher-skills, has an output contract (`references/output.md`) that sets hard requirements for the content of lesson documents. It says student-facing text reads at the students' reading level, and a teacher may state that level separately from the grade. The contract's own example is "my 6th graders read at a 2nd–4th grade level." Claude is to read that as grade-6 content carried in sentences a 2nd–4th grade reader can read: short sentences, everyday words, and one instruction at a time.